**How long a back end has to finish a Claude sign-in**

Five minutes is the lifetime of the value that your back end trades for an ID token in Sign in with Claude, currently a beta service. The value is also single-use, so it can't be redeemed a second time. For those reasons the token request belongs immediately after the callback has been verified, with `state` and `iss` matching and no `error` present. This short-lived value is the authorization code, delivered in the callback's `code` parameter.